Marcus works on Windows and told Claude Code to save its plan-mode files under `"docs\\plans"`. His colleague on a Mac pulled the same project settings and found the plans landing in `~/.claude/plans` instead.

Claude Code's `plansDirectory` setting falls back to `~/.claude/plans` in certain cases. On macOS, Linux and WSL, a resolved path containing a backslash triggers the fallback, and the Windows-style value has one. A forward slash fixes it and works on Windows too:

```json
{
  "plansDirectory": "docs/plans"
}
```

A second case involves location. The path is resolved relative to the project root, and if it ends up outside that root, as `"../plans"` does, Claude Code stores plans in `~/.claude/plans` rather than the directory you named.